**Progress updates on Claude Platform: what they show and how often they arrive**

An agent that calls tools can work for a long time before it produces a final answer. Progress updates, a beta feature of Claude Platform, give the user something to read during that work. They are the short notes that Claude writes between tool calls, and the feature lets an application display those notes while Claude's reasoning remains hidden.

The supported models are Claude Fable 5.2, Claude Mythos 5.2, Claude Fable 5.1, Claude Mythos 5.1, Claude Fable 5, Claude Opus 5.6, Claude Opus 5.5, Claude Sonnet 5.6 and Claude Sonnet 5.5. These models write updates as `thinking` blocks. With `display: "updates"` and the `thinking-display-updates-2026-08-18` beta, any `thinking` block containing text is a progress update, so an application can tell which blocks to show.

Updates do not come on a fixed schedule. A tool call has at most 1 update ahead of it, and Claude can skip any of them. Two conditions lower the frequency on these models. The first is the effort setting: at higher effort, Claude writes fewer updates. The second is the length of the work: in long chains of tool calls the notes become less frequent, so an agent that is making many calls can go quiet from the user's point of view.

An interface built on progress updates therefore has to expect tool calls with no note in front of them. It also has to expect empty update blocks, which can occur with any `display` value and for which it should render nothing.